**`rate_limits` in Claude apps gateway**

`rate_limits` is the Claude apps gateway configuration setting that controls the per-IP rate limits on the gateway's device-grant endpoints. Those endpoints handle the flow in which a developer signs the Claude Code CLI in by entering a code on the `/device` page. The scope of these limits is narrow: they apply only to the sign-in flow. Inference requests, meaning the prompts and completions that pass through the gateway to an upstream, aren't subject to them.